**Q: Last part of the privacy-legal cold-start interview. What's it after?**

Part 5, "Outputs and policy document location", is budgeted at 1 minute and asks three questions about where things are kept. In Anthropic's privacy-legal plugin (claude-for-legal repository), the cold-start-interview skill asks:

- Where you save completed privacy impact assessments (PIAs), data processing agreement (DPA) reviews and triage results, as a folder path or shared drive location.
- Where the actual privacy policy document lives, the one that is published or shared with customers.
- Whether output files follow a naming convention, such as `PIA_FeatureName_YYYY-MM-DD`, or are named ad hoc.

The interview introduces the part by saying, "I need to know where to look to keep your policy current."